Losing the prompt cache mid-conversation is the cost of adding a tool entry only at the moment a slow job first appears, and earlier thinking blocks can be affected as well. Both follow from changing `tools` after the conversation has begun. An agent that may use async tools on the Claude Messages API (Claude Opus 4.8 and newer models) avoids that change by listing the wait tool, `wait_20261101`, from request one and repeating it whenever a later request sends `tools`. Be ready to answer `wait` calls from that first request on.